**Requiring one particular tool call from Claude**

When an application needs exactly the `send_email` tool to be called, two other outcomes must be excluded: a call to a different tool, and a direct answer. The Claude Messages API excludes both when `tool_choice` names the tool. In the Python SDK, the argument to `client.messages.create` is:

```python
tool_choice={"type": "tool", "name": "send_email"}
```

This is forced tool use. It works on models such as Claude Opus 5, including with adaptive thinking, but errors with manual extended thinking. Claude Opus 5.5 and 5.6, Sonnet 5.5 and 5.6, Fable 5.1 and 5.2, and Mythos 5.1 and 5.2 refuse it with a 400 error.